Attaching to a Claude Code background session opens its full conversation, and it is also how you find the session's worktree path. A background session normally moves into an isolated git worktree under `.claude/worktrees/` before editing files. To see which path it uses, attach to its row in agent view (research preview) or run `claude attach` with the session's short ID, then check the session's working directory.